**Session history in the Claude Code VS Code extension**

Session history lets you pick an earlier session in Claude Code's VS Code extension. Version 2.1.354 (December 21, 2026) changed how it behaved in an editor tab while Claude was working: the picked session opened in a new tab. As a result, closing that tab no longer stopped the work that Claude had under way.